On is the default state for Claude in Claude Tag when no settings level says otherwise, which makes one omission in Terraform risky in both directions. Picture a channel switched off with a stored `false`: once the Anthropic provider clears that value, Claude comes on unless `false` is inherited. A channel switched on with a stored `true` goes off after clearing if it inherits `false`. The setting is `enabled`, and writing `enabled = false` holds Claude off. The Claude Tag API is in beta for Claude Enterprise organizations only.